**What an LLM gateway passes on for Claude Code**

An LLM gateway is a proxy that an organization runs between Claude Code and the model provider. Claude Code reaches it at the address set in `ANTHROPIC_BASE_URL`. The requests that Claude Code sends carry certain headers and fields that the gateway is required to forward. Claude Code's gateway compatibility guide describes what Claude Code sends to a gateway and identifies which of those headers and fields have to be forwarded.